# Memory Versions and Dreams in the Claude API Beta

A memory store in the Claude API beta holds individual memories, and two groups of endpoints build on it. One group deals with memory versions, and the other runs jobs called dreams.

Memory versions are addressed through the store. List Memory Versions and Retrieve a Memory Version are GET requests, and Redact a Memory Version is a POST to a path that ends in `/redact`. Deleting a single memory is a separate operation on the `memories` path.

```
GET    /v1/memory_stores/{memory_store_id}/memory_versions
GET    /v1/memory_stores/{memory_store_id}/memory_versions/{memory_version_id}
POST   /v1/memory_stores/{memory_store_id}/memory_versions/{memory_version_id}/redact
DELETE /v1/memory_stores/{memory_store_id}/memories/{memory_id}
```

A dream is an asynchronous job that uses past sessions to produce a reorganized version of a memory store. Create a Dream (POST `/v1/dreams`) starts the job, and the response is the dream itself, which the caller polls for the result. Sending GET `/v1/dreams/{dream_id}` returns one dream so that the caller can check its status, its output memory store and its token usage. To see the dreams in the workspace, a caller sends GET `/v1/dreams`, which puts the newest first.

The status of a dream determines which of two further actions applies. While a dream is `pending` or `running`, Cancel a Dream (POST `/v1/dreams/{dream_id}/cancel`) stops it. For a dream that is `completed`, `failed` or `canceled`, Archive a Dream (POST `/v1/dreams/{dream_id}/archive`) hides it from the default list of dreams.